**Four outcomes, three match arms: Claude batch results in Rust**

Succeeded, errored, canceled and expired are the four ways a request in a Claude API Message Batch can end. A reader built on the Anthropic Rust SDK can cover them with three arms on `line.result`. Successes carry a message and failures carry an error, so they bind `result` through `MessageBatchResult::Succeeded(result)` and `MessageBatchResult::Errored(result)`. The last two outcomes share a catch-all that prints `other.kind()`.

```rust
match line.result {
    MessageBatchResult::Succeeded(result) => { /* inspect result.message */ }
    MessageBatchResult::Errored(result) => { /* inspect result.error */ }
    other => eprintln!("{}", other.kind()),
}
```